With the browser use tool, Claude navigates, reads and interacts with webpages in a browser environment that belongs to the developer. It is meant for tasks that stay inside the browser, and for those it fits more closely than the computer use tool. The two differ in scope: computer use gives Claude screenshot, mouse and keyboard control of a desktop environment, while browser use works on webpages.